Because the session proposing changes in an eval hillclimb for a Claude app must not see held-out content, some files can reach a results page only as links. These are the transcripts, artifacts and judge explanations (the grader's reasoning) belonging to the test split. Quoting is narrow as well: a transcript line appears on a custom hillclimb results page only if the round's change note, `change.md`, has quoted it already.